# Worked example: tracing requests through an Allow and a Deny on Claude Platform on AWS

Suppose a role on Claude Platform on AWS, where each API route maps to an AWS IAM action prefixed `aws-external-anthropic`, has two policies attached. The first is the AWS managed policy `AnthropicInferenceAccess`, which grants `Get*`, `List*`, `CreateInference`, `CreateBatchInference`, `CancelBatchInference`, `DeleteBatchInference`, `CountTokens` and `CallWithBearerToken`. The second is the feature-lockdown policy:

```json
{
  "Version": "2012-10-17",
  "Statement": [
    {
      "Effect": "Deny",
      "Action": [
        "aws-external-anthropic:CreateBatchInference",
        "aws-external-anthropic:CreateFile"
      ],
      "Resource": "arn:aws:aws-external-anthropic:us-west-2:123456789012:workspace/wrkspc_01AbCdEf23GhIj"
    }
  ]
}
```

This Deny is meant for a workspace that handles Zero Data Retention (ZDR) data, which must not persist server-side. Here is what happens when the role calls that workspace:

| Request | Action | Outcome |
| --- | --- | --- |
| `POST /v1/messages` | `CreateInference` | Allowed |
| `POST /v1/messages/batches` | `CreateBatchInference` | Denied |
| `POST /v1/files` | `CreateFile` | Denied |
| `GET /v1/files` | `ListFiles` | Allowed through `List*` |
| `GET /v1/files/{id}/content` | `GetFile` | Allowed through `Get*` |
| `POST /v1/messages/batches/{id}/cancel` | `CancelBatchInference` | Allowed |

The first three rows show the intended effect: synchronous inference keeps working, while new batches and file uploads are refused on this one workspace. The last three rows show the limit. The Deny names two creation actions, so reading, listing, cancelling and deleting are left to whatever the Allow policy grants. Blocking those operations requires adding their actions to the Deny.

Now detach `AnthropicInferenceAccess` and repeat the first request. It no longer succeeds, because a policy made up solely of Deny statements confers no permissions. The lockdown always needs an Allow partner, which can be the managed policy above or a custom policy granting synchronous inference on a single workspace.